A developer's eval runner for a Claude-powered grant-proposal outliner sends two requests at a time and retries any failure immediately. He wants to turn the parallelism up so that tuning rounds finish faster.

More parallelism is the right goal. In eval hill-climbing, where each round changes the app and re-scores it on a fixed eval, the loop's cadence is gated on how fast each pass finishes, so the runner's concurrency should be maxed out, up to the rate limit. The condition is that retries back off with jitter, meaning growing waits with some randomness added. His immediate retries are a hot retry loop. In a shared-quota environment, maxed-out concurrency combined with such a loop converts someone else's burst of traffic into his zero scores. He should fix the retry logic first and raise concurrency afterward.